Carla, a QA engineer, leaves a Claude Code session working in the background with browser access while she handles other tickets. She worries about two things: whether the session keeps its launch options after it is put to rest and woken again, and why it refuses to edit files in the repository folder she shares with it.

Claude Code 2.1.169 (June 8, 2026) covered both. It made background sessions preserve `--ide`, `--chrome`, `--bare`, `--remote-control` and other flags across retire and wake, so her `--chrome` flag survives.

The refusal is intended. A background session's edits to a shared checkout are blocked until it enters a worktree, a separate git working copy, with `EnterWorktree`. The same release began telling background sessions about this block, which avoids a wasted, rejected edit before they call `EnterWorktree`.